A bakery chain's purchasing agent keeps placing odd flour orders through a supplier tool. The developer's first impulse is to delete the vault that the agent uses.

Under workload authorization grants, the beta feature by which a self-hosted Claude Managed Agents server gets OAuth access tokens for agents, that is the wrong move. If the `wag` credential or its vault is deleted or archived, running sessions call the MCP server with another credential or none. Both stay in place.

Revocation at the authorization server isn't instant either. An issued token can work until it expires, even when revoked. The servers reuse a session's token until it nears expiry, for an hour at most, and until then that session can miss changes at the authorization server. The stop procedure begins elsewhere, with removing the MCP server's entries and toolsets from the agent and its subagents.